Red text in the build log of a travel agency's roster exporter says only `403 Forbidden`. The job pulls the member list of a Claude Enterprise organization, and the developer on call has no idea which credential a colleague pasted into the pipeline.

On the Compliance API's directory endpoints, two causes are worth checking, in this order.

First, read the key's prefix. `sk-ant-admin01-...` marks an Admin API key, and calls authenticated with one return 403. Only a Compliance Access Key, which begins `sk-ant-api01-...`, is accepted.

Second, check the scopes. List organization users (`GET /v1/compliance/organizations/{org_uuid}/users`) requires `read:compliance_user_data`. A Compliance Access Key holding only `read:compliance_org_data` gets 403 there. A key intended for directory enumeration should be created with both scopes, so that it can list organizations as well as their members.